**Q: My startup hook copies skills into `.claude/skills/`, but they're sometimes missing for my first prompt. Am I stuck opening a second Claude Code session to get them?**

You aren't. Skill discovery normally runs before `SessionStart` hooks finish, so files a hook writes into `~/.claude/skills/` or `.claude/skills/` can be missing when the first prompt runs. Return the boolean field `reloadSkills` set to `true`, and Claude Code re-scans the skill and command directories after the SessionStart hooks complete. The skills your hook installed are then available in the same session. End the hook script with this line:

```bash
echo '{"hookSpecificOutput": {"hookEventName": "SessionStart", "reloadSkills": true}}'
```